Priya runs a tutoring service, and her agent on Claude Managed Agents forgets each student's weak spots between lessons. She has been pasting old notes into the first message of every new session.

A memory store in the Claude API fits her need. It is a named container for agent memories, and it is scoped to a workspace. The API represents it as an object with `type` set to `"memory_store"`, under the schema name `BetaManagedAgentsMemoryStore`.

Priya creates the store with `POST /v1/memory_stores`, a beta endpoint that needs `agent-memory-2026-07-22` or `managed-agents-2026-04-01` in the `anthropic-beta` header. She then attaches the store to a session through the session's `resources[]`. Once attached, the store is mounted as a directory, and the agent can both read from it and write to it.